**My invoice sheet is a mess: three date formats, empty rows, notes to myself in random cells. I should fix all that before uploading it to Claude, right?**

There's no need. Claude can work with data that is messy or even incomplete, and everything you listed is something it handles: inconsistent date formats, blank rows, notes typed into cells, and mixed formatting. Upload the sheet in whatever shape your own tracking habits left it, and Claude will organize it as part of building your spreadsheet. Your preparation time is better spent on completeness. Check that all of your invoice records are in what you upload, and leave the formatting alone.